Wiring up the API, trying out a few ideas and running early evals, meaning evaluations, are the first steps that Anthropic suggests for a $1,000 API credit it grants to founders. The credit is given once, and a company can use it from the moment its application is approved. It is a member benefit of Claude Startups, according to Anthropic's October 6, 2026 announcement expanding that program.